**Q: Production mode in openshell-policy: blocked agents can't request new access at all, correct?**

Correct. The Run (production) phase of the `openshell-policy` quickstart in anthropics/claude-quickstarts asks whether an agent is held to what was agreed. Proposals, the mechanism that lets a blocked agent suggest a new network rule during staging, are off, so a blocked agent stays blocked and says so. The starting policy is frozen too, and it changes only through a reviewed commit that is proved in CI. The dispatcher and the audit collector run in this phase, while the reviewer only answers "no".